A frontend developer called Yusuf renamed a component library across hundreds of files and opened everything as a single pull request. One of the evaluations that feed the sign-off check never returned an answer, and he wondered whether he should simply wait.

The check is Claude Approvals, which reports on GitHub pull requests who still has to approve. Yusuf opens **Classifier results** in Claude's comment, where each classifier run's state and the reason for a missing answer are shown. His run had more to read than one run can handle, and a large diff is an example of what causes that.

The step to try is a smaller pull request, so he moves part of the rename into a separate one. This reason differs from a run that reached its budget, where raising a `time` or `cost` that is under its maximum is also an option.